**Does `.async_tools(...)` on a Claude Managed Agents session just take `true`? I'm using the Rust SDK.**

Pass it a params value: `BetaManagedAgentsSessionAsyncToolsParams::enabled()`. The type lives in `anthropic::types::beta::sessions`, the same module as `SessionCreateParams`, and Managed Agents as a whole is a beta feature under `client.beta()`. Chain the method onto the session parameters after `.build()`:

```rust
use anthropic::types::beta::sessions::{
    BetaManagedAgentsSessionAsyncToolsParams, SessionCreateParams,
};

let params = SessionCreateParams::builder()
    .agent(&agent_id)
    .environment_id(&environment_id)
    .build()
    .async_tools(BetaManagedAgentsSessionAsyncToolsParams::enabled());
```

Send `params` to `client.beta().sessions().create(params)`, and the new session has async tools enabled. The variables `agent_id` and `environment_id` hold the IDs of your existing agent and environment.